"Requirements alignment" is an item on the work agenda of the MCP Progressive Disclosure Working Group, and its status is In Progress. All of the group's facilitators champion it. The work consists of reviewing approaches and identifying common requirements and gaps. The agenda itself is not exhaustive and will change as this Model Context Protocol group finds new areas of interest.